Full page content can still appear in a Claude API response even after a developer has asked for nested web fetch blocks to be left out. This is expected when the fetch was a direct call or when the code execution call around it paused partway. In both cases the complete result is returned so that it can be included in the following request. No value of `response_inclusion`, the `web_fetch_20260318`-or-later parameter, including `"excluded"`, suppresses these results.